**Q: I run Claude Code through Vertex. Is there a switch to keep the prompt cache alive for an hour? I've only seen a Bedrock one.**

Yes. Claude Code 2.1.108, released April 14, 2026, added the `ENABLE_PROMPT_CACHING_1H` environment variable, which opts you into a 1-hour prompt cache TTL (time to live, meaning how long a cached prompt lasts). It was added for API key, Bedrock, Vertex, and Foundry setups, so Vertex is covered.

The Bedrock-specific variable you saw, `ENABLE_PROMPT_CACHING_1H_BEDROCK`, was deprecated in that release but still honored, so existing Bedrock configurations kept working. For the opposite need, the same version added `FORCE_PROMPT_CACHING_5M`, which forces a 5-minute TTL. Run `claude --version` to check which version you have installed.